Server-side fallbacks, fallbacks after a refusal and routers switch the Claude model without your code choosing to, and another provider's model can also take a turn. Under preserved thinking, the Claude API feature that determines which earlier thinking blocks a model can use, the instruction in these cases is to keep sending the whole conversation. A turn that holds a `fallback` block has its own rule about which blocks to leave out. Any switch can land on a model that doesn't accept system messages.